Renaming a published plugin in the `claude-plugins-official` marketplace normally breaks existing installs with a `plugin-not-found` error. When a rename is genuinely unavoidable, those installs can be migrated automatically: at the user's next sync, Claude Code's plugin loader swaps the old slug for the new one transparently. It learns the mapping from an entry in the top-level `renames` map of `.claude-plugin/marketplace.json`:

```json
"renames": {
  "old-name": "new-name"
}
```